**When `origin/HEAD` exists**

`origin/HEAD` is the local git ref that Claude Code's `/security-review` diffs your branch against. Git creates it only when the remote advertises a default branch and your fetch refspec covers that branch, as a full `git clone` of a remote with commits does. The ref is missing in these setups:

* A single-branch or CI checkout, whose refspec is too narrow
* A remote whose server-side HEAD points at a branch nobody pushed
* A repository with no `origin` remote, or one you never fetched